**Q: My shell exports `ANTHROPIC_API_KEY`, but I want one `ant` command to run with a different named profile. Do I need to unset the variable first?**

Not if you run the latest version of `ant`, the Claude API's command-line tool. Add the global flag `--profile` with the profile's name, and that named profile is used for the command. In the latest version, the flag wins over both credential environment variables, `ANTHROPIC_API_KEY` and `ANTHROPIC_AUTH_TOKEN`, so either one can stay exported.

```bash
ant models list --profile my-profile
```

Here `my-profile` stands for the name of a profile you already have. The selection applies to that one command. The precedence rule is tied to the latest `ant` release, so update the CLI before you depend on it.